**`client.beta.sessions.update(session.id, budget=None)`**

This Python call removes the spend cap from a Claude Managed Agents (beta) session for good:

```python
unbudgeted_session = client.beta.sessions.update(session.id, budget=None)
print(unbudgeted_session.budget)  # None
```

Work that the budget had paused resumes, and the `session.updated` event that results carries `budget` set to `null`. Equivalent forms are `"budget": null` in JSON, `budget: null` in TypeScript, `budget: nil` in Ruby, `Budget = null` in C#, and `--budget null` in the CLI. The session can't be given a new budget afterward.